Finance at a custom-printing shop wants the greeting-card writer's Claude API spending billed apart from the internal tools. The card writer logs in with tokens from the company's identity provider instead of an API key.

With Workload Identity Federation, a federation rule decides which incoming JWTs become short-lived Anthropic access tokens. The rule's `workspace_id` (`wrkspc_...`) names the workspace whose quota, billing and rate limits apply to those tokens, so the developer points it at the card writer's workspace. That workspace must belong to the same organization, and the rule's target service account must be a member of it.

Creating a rule requires either `workspace_id` or the boolean `applies_to_all_workspaces` set to `true`, which enables the rule in every workspace of the organization. With an all-workspaces rule, each `POST /v1/oauth/token` request must itself include a `workspace_id`.